**Post-incident review: an overnight Managed Agents run that stopped partway (Rust SDK)**

**Summary.** A team ran an unattended coding job on Managed Agents (beta) through the Anthropic Rust SDK. By morning the session was still waiting on a single tool call.

**Configuration.** The agent's toolset set one default for its tools and then adjusted two tools individually. Every type shown is imported from `anthropic::types::beta::agents`, the module that also provides `AgentCreateParams`.

```rust
use anthropic::types::beta::agents::{
    BetaManagedAgentsAgentToolset20260401Params,
    BetaManagedAgentsAgentToolsetDefaultConfigParams, BetaManagedAgentsPermissionPolicy,
    BetaManagedAgentsWebFetchToolConfigParams, BetaManagedAgentsWebSearchToolConfigParams,
};

let toolset = BetaManagedAgentsAgentToolset20260401Params::new()
    .default_config(
        BetaManagedAgentsAgentToolsetDefaultConfigParams::new()
            .permission_policy(BetaManagedAgentsPermissionPolicy::auto()),
    )
    .add_config(BetaManagedAgentsWebFetchToolConfigParams::new().enabled(false))
    .add_config(BetaManagedAgentsWebSearchToolConfigParams::new().enabled(false));
```

The agent received this value through `.add_tool(toolset)`.

**Cause.** The permission policy, which decides whether a tool call needs approval, was `auto`. That policy allows a call to pause until the application approves or denies it. The team's event-stream loop logged events and had no branch that replied to a paused call.

**Ruled out.** One engineer suspected the two disabled web tools. The job edited local code and had no use for the web, so leaving web fetch and web search off was correct. They should be enabled only for work that requires web access.

**Actions.**
1. The stream loop now answers each paused call.
2. During attended runs it asks a person or applies the team's own rule.
3. When no one is watching the run it denies the call. A proposal to allow every paused call was rejected.